An invoicing agent cannot reach the billing API, even though the developer listed `billing.example.com` on the stored key's permitted hosts.

Two separate lists are involved in Claude Managed Agents (beta). The `networking` setting on a vault credential names the hosts the secret is for, but it does not open them. The environment, which governs the sandbox's network access, must allow the host as well. In a `limited` cloud environment, that means adding it to `allowed_hosts`, as in this Python SDK call:

```python
environment = client.beta.environments.create(
    name="invoicing-agent",
    config={
        "type": "cloud",
        "networking": {
            "type": "limited",
            "allowed_hosts": ["billing.example.com"],
        },
    },
)
```

Once both lists name the host, the sandbox can reach the billing API, and Managed Agents swaps the real key in for the placeholder on outgoing HTTPS requests to it.